**OK to validate local session IDs with a regex?**

*They all look like `clls_01HxKpLmNoPqRsTuVwXyZaBc`. I export Compliance API sessions nightly and planned a fixed-length column plus a pattern check, with timestamps to catch duplicates.*

Drop both ideas. IDs of local sessions (Claude Enterprise sessions that run on users' machines) are opaque strings, and their format might change without notice, so store and compare them whole without parsing.

Timestamps are unsuitable for spotting duplicates because `created_at` is the time of the earliest retained call, and it advances as older calls age out. The same session can therefore show different values on two runs. Deduplicate sessions on `id`, and when you re-fetch transcripts from the messages endpoint, deduplicate the messages on their `id` as well.